**Adjusting typing, uploads, scrolling and JavaScript execution**

Keyboard input, form filling, file uploads, scrolling, waiting and JavaScript execution can each be overridden on their own in the Claude API browser tool family. The matching member names are `key`, `hold_key` and `type` for the keyboard, `form_input` and `file_upload` for forms and files, `scroll` and `scroll_to` for scrolling, plus `wait` and `javascript_exec`. In the beta Messages endpoint (POST `/v1/messages`), overrides for these nine members go under `configs` on the `browser_toolset_20260801` entry. Any member whose key is omitted uses its defaults.